# How to prepare Claude Cowork for a regulatory applicability brief

An applicability brief explains which parts of a regulation apply to your company. These steps give Claude Cowork the tools and files it needs before you ask for one.

**1. Add connectors.** A connector lets Claude work directly with one of your systems. Add one for each tool you want Claude to use, for example Google Drive, Microsoft 365 or CoCounsel Legal (Thomson Reuters). Permissions and access remain under your control.

**2. Consider the CoCounsel Legal connector for citations.** With it connected, Claude can ground the brief in authoritative content and supply citations that you can verify.

**3. Collect the inputs in one folder on your machine.** Three things belong there: the regulation PDF, your product descriptions and your current policies. A folder for the EU AI Act might look like this:

```
Regulatory/EU-AI-Act
  eu-ai-act-final-text.pdf
  product-descriptions.docx
  current-privacy-and-ai-policies.pdf
```

**4. Make it the working folder.** In the Claude desktop app, choose **Add folder** and select it. The folder works in both directions: Claude reads the documents from it and writes the applicability brief and the action table back into it, so the results end up beside the regulation text.

**5. Save the folder as a project.** Doing so keeps your product context, instructions and memory attached, so they are still in place when the next rule is published.

With these steps done, the brief that Claude drafts is written against what you actually ship.